**I'm adding a Zoom Virtual Agent bot to our website. I assume that every time we change where the bot first sends visitors, we have to redeploy the site. Is that right?**

No, a redeploy isn't needed if you follow the website campaign entry scenario in the virtual-agent skill of the Zoom plugin, a partner-built Claude plugin in Anthropic's knowledge-work-plugins repository. The skill recommends using the campaign embed snippet to control initial bot routing without code redeploys.

When the bot should act differently from one page to another, the skill points to four methods: `show()`, `hide()`, `open()` and `close()`. The two recommendations divide the work. Initial routing belongs to the campaign embed snippet, and page-specific behavior belongs to those method calls.